New Code sessions in Claude Desktop on 3P bypass the proxy entirely when the proxy auto-config (PAC) file lists `DIRECT` after a proxy that is down, and this lasts until the proxy returns. A result of `DIRECT` for the inference endpoint also counts as having no proxy, as does a result made up only of `SOCKS`. To get the inference endpoint proxied, the file has to return an HTTP `PROXY host:port`. These rules govern the PAC file referenced by `egressProxyPacUrl`.